**Reviewing a teammate's PR for Claude Managed Agents webhooks. They read `data.id` on `session.status_idled` events and argue that it works, since it equals the session ID. Should I ask for a change?**

Ask for it. Your teammate is right about the value: in a `session.status_idled` payload, `data.id` and `data.session_id` can both read `session_01XYZ...`. The difference is their status. `data.id` is deprecated, and the field to read is the one named for the resource, which for a session is `data.session_id`. The fix in Python is a single attribute:

```python
data = event.data
session = client.beta.sessions.retrieve(data.session_id)
```

In this snippet, `event` is the parsed webhook returned by `client.beta.webhooks.unwrap()` once it has checked the signature.